Cache diagnostics on the Claude API link each turn of a conversation to the message before it. From the second turn onward, a Go request passes along the previous message's ID, and no turn leaves the diagnostics out. In the Anthropic Go SDK that ID goes in `PreviousMessageID` of an `anthropic.DiagnosticsParam`, which is assigned to the request's `Diagnostics` field.

```go
// previous is the message from the turn before
Diagnostics: anthropic.DiagnosticsParam{PreviousMessageID: anthropic.String(previous.ID)},
```